An accounting startup runs its agent as a web service that handles short requests and can't keep a line open to anything. It does have a public HTTPS address, and the team wants a remote billing server to tell the agent when a payment arrives.

The webhook delivery mode of MCP Events, the Model Context Protocol (MCP) extension in Beta for upstream events, is the match: it suits remote servers and clients that can't hold a connection. The client calls `events/subscribe` and registers a callback URL, which must be `https`. The server then POSTs signed events to that URL. The subscription runs under a renewable TTL (time to live), so the client renews it to keep deliveries coming. The mode is available only if the payment event type lists webhook among its `delivery` modes. Webhook ordering is best-effort, and the `timestamp` field orders events.